For convenience, the developer of a language-exchange app plans to tuck each member's home address and date of birth into the per-user record on Claude Platform. The workspace uses the company's own encryption key, so he assumes the record is covered by it.

These records are user profiles, and customer-managed encryption keys (CMEK) don't encrypt them. Profile fields such as `name` and `metadata` are encrypted with Anthropic's key. The feature stays available in a CMEK setup, but it comes with a direct warning: don't store sensitive personal data in profile `metadata`.

Addresses and birth dates therefore belong in the app's own database, with `metadata` kept for non-sensitive values. Message content from members' conversations is treated differently, since CMEK does encrypt it with the company's key.